**The simplest starting point for the Zoom Video SDK on Windows**

To see the least code that gets a Windows app into a Zoom Video SDK session, a developer needs an example that initializes the SDK, authenticates with a JWT, joins and leaves the session, runs the Windows message loop and implements a basic delegate. Zoom's official sample covering exactly these topics is VSDK_SkeletonDemo. The Zoom plugin for Claude lists it in its Video SDK Windows samples guide as a "Minimal session join" and the "Simplest starting point".